Sensitivity label blocking (beta, Claude Enterprise plans) looks at email attachments separately from the email that carries them. The Microsoft 365 connector refuses to open a Word, Excel, PowerPoint, or PDF attachment with a blocked Microsoft Purview label even when the email itself isn't blocked. Password-protected PDFs and encrypted Office attachments are refused whatever label they have.